**Pairing `disableSideloadFlags` with a marketplace lockdown**

`disableSideloadFlags` is the Claude Code managed setting that belongs beside the most common plugin lockdown. In that lockdown, an organization allows two marketplaces, meaning catalogs of plugins: the official one and its own. The marketplace allowlist governs the catalogs that plugins come from, and it doesn't block `--plugin-dir`. Adding `disableSideloadFlags` keeps users from loading plugins from a local directory or from a URL as well.